The source for a documentation-translation service lives in a GitHub repository, and its developer expected the Markdown files to be waiting when the agent started. The agent runs on Claude Managed Agents (beta) in a self-hosted sandbox, meaning a container that the team launches on its own infrastructure. The working directory came up empty.

Nothing is misconfigured. Anthropic doesn't mount files or GitHub repositories into self-hosted sandboxes, so getting per-session content into one is the developer's job.

With a spawn script or the SDK poller launching one sandbox per session, the developer records a reference, here the commit SHA, in the session's `metadata` field. The launch code then retrieves the session with `GET /v1/sessions/{session_id}`, reads that reference, and puts the files in the working directory before any tool runs.